**Q: The "Three.js" in Claude's Three.js 3D Viewer plugin is a file format for 3D models, right?**

No, Three.js is a software library. The plugin's entry in the Claude marketplace describes it as "a popular JavaScript library for rendering 3D graphics in the browser." The plugin takes its name from that library because Three.js is what powers it. Three.js 3D Viewer is a demo interactive viewer, and it uses the library to render 3D scenes and models. The two names therefore refer to different things: Three.js is the JavaScript library for browser 3D graphics, while Three.js 3D Viewer is the Claude plugin built on it.